Fearing that chats disappear once they end, the developer of a genealogy research agent copies every transcript to his own disk. He hopes to feed them back to Claude one day so that it can distill what the agent learned about each family tree.

On Claude Managed Agents the transcripts are still there. Sessions are stateful resources, and their transcripts persist until the developer deletes them. Dreams, a research preview, take past sessions by ID together with a memory store and write a new, reorganized store, so he passes `session_ids` for the conversations he wants mined. Dreams are not eligible for zero data retention (ZDR), except for self-hosted Managed Agents under Legacy ZDR. One caution applies when he does clean up: deleting an input session while a dream is `pending` or `running` makes the dream fail with `input_session_unavailable`.